When a pet-insurance quoting chatbot moved to a new deployment, its back end received a new service name from the identity provider. Issuer, keys and audience are unchanged, yet the developer is told to check the app's settings before cutover.

The reason is the `sub` claim. In Claude Platform OAuth (beta), the client assertion is a JWT from the identity provider, and `sub` holds the back end's subject, such as `workload:prod:claude-integration-backend`. If the app's client authentication settings include a subject pattern, the subject must match it.

Broadening the pattern until everything passes has a cost. `auth.claude.com` accepts any JWT from that identity provider that fits the app's subject pattern and claim conditions. The developer therefore updates the pattern to cover the new name and keeps both settings narrow, which limits the JWTs that can authenticate as the app.